The launch plan for a museum audio-guide script generator puts "bring our own encryption key" in week one and "revisit how long data is stored" in week six. The developer reviewing the plan swaps the order.

The product runs in a Claude Platform workspace, and the feature involved is customer-managed encryption keys (CMEK): the key stays in the customer's key management service (KMS), and Claude holds a record pointing to it. Attaching the key to a workspace on Claude Platform locks that workspace's data retention setting. The attachment can't be undone, as the key can be neither removed nor replaced.

So the team settles the retention setting first, confirms it on the workspace, and attaches the key afterward. From the time it takes effect, the key protects the data written.